**I never turned thinking on with Claude Opus 4.7, so my code ignores it. After moving to Claude Opus 5.6, can I keep ignoring it?**

No. Handle thinking blocks in every Claude Opus 5.6 response, and budget for their tokens. This applies from Claude Opus 5, 4.8, 4.7, 4.6, 4.5, and 4.1, and from Claude Sonnet 5.5 and Claude Sonnet 5.

If your app shows thinking, or the text between tool calls, ask for summaries with `display` (`display_` in Ruby, `Display` in C# and Go).

Waiting time needs attention as well. Show progress and avoid timeouts if you stream summaries, use LiteLLM, or have a client that waits for text. That step covers the same starting models plus Claude Opus 5.5.